Marisol runs a small bakery and has built a Claude skill that scales recipes for wholesale orders. Claude has just finished an automated run that tested new wordings of the skill's summary, and she wants to know which wording won and whether it has been saved.

The skill-creator skill, in Anthropic's anthropics/claude-plugins-official repository, covers this in "Step 4: Apply the result", the last step of description optimization. The optimization loop returns JSON containing `best_description`, chosen by its score on held-out test queries rather than training queries to avoid overfitting. Claude is told to take that value and update the skill's SKILL.md frontmatter with it. The description field there is the primary mechanism deciding whether Claude invokes a skill. Claude then shows Marisol the description before and after the change and reports the scores.